A museum's audio-guide app closes for the winter, and its developer, Tomasz, wants the credential it uses for Claude switched off until spring. He needs to be able to bring the same credential back later.

The Claude API's beta reference covers both directions. The Disable API Key endpoint turns an API key off until it is enabled again:

```
POST /v1/organizations/api_keys/{api_key_id}/disable
```

When the museum reopens, Tomasz calls the Enable API Key endpoint, which turns a disabled API key back on:

```
POST /v1/organizations/api_keys/{api_key_id}/enable
```

Both calls use `POST`, with the key's ID in place of `{api_key_id}`. Disabling fits his case because it lasts only until the enable call. The separate revoke endpoint would not fit, since it turns a key off for good.